The 24-hour processing window of the Message Batches API matters when planning batches that use extended output, the beta enabled by the `output-300k-2026-03-24` header. One response of 300,000 tokens can take longer than an hour, and a batch can expire if it does not complete within 24 hours. Cost needs no special planning: extended output is charged at standard batch pricing, the same 50 percent discount from standard API prices that other batch usage receives.